Aiko leads a platform team and put `model` in Claude Code's managed settings so that everyone would use the same model. She then watched a developer switch to another with one command.

The managed `model` key only sets a default. Developers can change it with the `--model` flag, the `ANTHROPIC_MODEL` environment variable, or the `/model` command. To limit the choice, Aiko deploys one of these alongside it:

- `deniedModels`
- `availableModels` plus `enforceAvailableModels`, where the second key makes the limit cover the model picker's Default option

The managed `fallbackModel` key has the same gap. A developer can change it with `--fallback-model`, and the keys that limit it are `deniedModels` or `availableModels`. Aiko can keep `model` and `fallbackModel` as starting values and rely on the limiting keys for enforcement.